Using Anthropic's AI assistant without paying anything is possible, though the amount of use is limited. Anthropic calls this option the Free plan for Claude. It sits first in the list of plans on claude.com, ahead of Pro, Max, Ultra, Team and Enterprise, and Anthropic describes it as needing no payment.